Subtitles for an entire TV season need one consistent glossary, so a localization studio wants all episodes in a single request with a long reply. Its developer has shortlisted Claude Sonnet 4.6 and Claude Haiku 5.5 and assumes the Haiku must be the smaller container.

The stated limits are equal: both models have a 1M context window and 128K max output tokens. The difference to watch is counting. Claude Haiku 5.5 uses a newer tokenizer, the component that turns text into tokens, and it counts the same text as about 30% more tokens. Size estimates made with an older tokenizer should be redone before a season is packed close to the limit.

The Models API reports live limits, here with the Python SDK:

```python
for m in client.models.list():
    print(m.display_name, m.max_input_tokens, m.max_tokens)
```